A technology manager at a city government office is reading about agent security and wants to know whether the advice speaks to organizations like hers, and what it would actually do. Anthropic's guide "Zero Trust for AI agents" addresses regulated industries directly, naming healthcare, finance, and government among them. For those industries, Anthropic says its framework does three things. It verifies agent actions. It grants minimum necessary permissions. It contains damage when compromise occurs. The manager's sector is on the guide's list, so these three functions are what she can look for when weighing the framework. Anthropic also states that the guide is offered for readers' own evaluation, not as legal, compliance, or security assurance for any particular environment.